**I've been treating Claude Managed Agents sessions as throwaway objects, like a single request. Is anything kept on the server?**

Yes, the transcript is kept. A session in Claude Managed Agents (beta) is an agent instance within an environment, and it is a stateful resource that maintains conversation history across interactions. Its transcript persists until you delete it. Walking away from a session in your code doesn't remove that record, so deletion is a step you have to take.

This matters for zero data retention (ZDR) as well. Sessions are not eligible for ZDR, with a single exception: self-hosted Managed Agents under Legacy ZDR. Outside that arrangement, plan on sessions storing data and decide when your application deletes transcripts it no longer needs.